After a contractor's project ended, an IT administrator named Leila wants to confirm that all of his Claude Code credentials were cancelled. She searches the revocation records for his email address and finds nothing.

The empty search is expected. In the Claude Compliance API's `claude_code_credential_revoked` activity, the `user_id` field is set when a revocation targeted every Claude Code credential minted for a user. It holds the user's tagged account ID, such as "user_01HX...", and never an email, because the tagged ID is the only form the revocation API accepts. That form joins against the account identifiers in other activities. Leila should take the contractor's tagged account ID, request `GET /v1/compliance/activities` with `activity_types[]=claude_code_credential_revoked`, and look for that ID in `user_id`.